**Q: To change what a Claude Tag routine covers, do I delete it and rebuild it from scratch?**

That isn't needed. A routine is standing work that Claude Tag runs on a schedule in a channel, such as a weekly status digest, and you change its coverage by describing the change in a message. Anyone in the channel can do this, whether or not they created the routine. Claude applies the change from the next run. For instance, if the weekly digest should also read a second channel, say so, and the next scheduled digest will cover it.